**I've built a session tool runner for Claude Managed Agents in Go with `NewToolRunner`. How do I drive it, and should every error it yields crash my program?**

Range over `runner.All()` and inspect the error on each iteration. One error is exempt: ignore anything matching `anthropic.ErrSessionTerminated`. Treat every other non-nil error as a failure.

```go
defer runner.Close()
for _, err := range runner.All() {
    if err != nil && !errors.Is(err, anthropic.ErrSessionTerminated) {
        panic(err)
    }
}
```

Here `runner` is the value returned by the Go SDK's beta method `client.Beta.Sessions.Events.NewToolRunner`, the helper that executes allowed custom tool calls and sends their results. The match uses the standard library's `errors.Is`. The loop discards the first value of each iteration with `_`, since only the error needs checking in this pattern.